**Does a skill made with build-agent only work for the example I showed it?**

No, and the instructions guard against exactly that. The build-agent skill in Anthropic's Small Business plugin, which turns a repeated manual task into a reusable skill, tells Claude not to hardcode the example case. Its wording is: "Names, dates, and amounts vary; the sequence does not." So if you demonstrated the task with last Tuesday's file and one particular customer, Claude is meant to treat that customer's name, that date and those amounts as things that change from run to run, and to keep the order of steps as the fixed part of the skill.